`--plugin-dir` is the Claude Code flag that points to a local development copy of a plugin. Version 2.1.74, released March 12, 2026, changed its precedence: a local copy began overriding an installed marketplace plugin that had the same name. One exception applied. If managed settings force-enabled that plugin, the local copy did not override it.